**Users wander off for ten minutes between messages and my cached prefix stops paying off. Fix?**

Gaps longer than five minutes between Claude API calls that share a cached prefix have two remedies: the 1-hour cache TTL (the cache's time to live) or a keep-alive. A ten-minute pause falls inside the range of the 1-hour TTL. Calls spaced hours apart do not, so don't expect the longer TTL to bridge those.

Before changing anything, confirm that there is a problem. A prompt cache that is already reading well should be left alone. Look at where the misses come from, too: misses caused by concurrent batch requests are not a sign of a cache breaker, so they give you no reason to rework the prompt.